Someone working in Claude on the web can query their Benchling research data from there. Web use is possible because of the type of connector involved: the link between Claude and Benchling is a remote connector. It is called the Benchling connector, and it gives Claude access to the study records stored in the user's Benchling workspace after a sign-in with a Benchling account.